Last month, a bike-share repair assistant needed Claude API access in a single workspace. Now the mechanics' app and the rider-facing app live in separate workspaces, and the team has opened the same short-lived-token setup to both. The developer wonders how a token knows where it belongs.

With Workload Identity Federation, the `workspace_id` field of `POST /v1/oauth/token` scopes the minted token. It takes a tagged ID (`wrkspc_...`). While the federation rule was bound to one workspace, the field was optional: when it is omitted, the server selects the rule's sole enabled workspace. Once the rule is enabled for more than one workspace, or for all workspaces, the field is required.

Services that let the Anthropic SDK perform the exchange supply the value through an environment variable:

```bash
export ANTHROPIC_WORKSPACE_ID="wrkspc_..."
```

Each app sets the ID of its own workspace.